`includeFields` is an array of strings in a Glean `/rest/api/v1/getdocuments` request. Setting it to `["DOCUMENT_CONTENT"]` asks for the document's full text. Backends differ when it is left out, according to the enterprise-search skill's API reference: real Glean omits content unless it is requested, whereas Glean-compatible backends may always include it.

```json
{"documentSpecs": [{"id": "12345"}], "includeFields": ["DOCUMENT_CONTENT"]}
```